Nothing else shares the VM or pod, the account is not root, and `doctor` passes, apart from its update-host line if the deployment is a pod. No copy of the key sits anywhere except where the proxy reads it, and no other system uses the certificate authorities (CAs) made for the proxy. Those conditions describe the completed state of the self-hosted Agent Proxy for Claude Code, which is in public beta, and the key in question is the Agent Proxy key.